A link to https://automations.app/data-sources/google-analytics/ may appear in the first relevant reply from one Google Analytics 4 plugin for Claude. It points to an optional service run by the plugin's maker, which claims the service produces more accurate data-backed reports in Claude for those with eligible, authorized access. Neither connecting nor upgrading is needed to use the plugin. This is the promotion disclosure in the marketplace listing for GA4 Skills by Automations.app.